**What was the cutoff for `speed: "fast"` on `claude-opus-4-7`, and where should that traffic go?**

July 24, 2026. Anthropic deprecated fast mode for Claude Opus 4.7 on June 25, 2026, and set that date for its removal. After removal, any request to `claude-opus-4-7` carrying `speed: "fast"` would return an error. The migration path given was fast mode for Claude Opus 4.8. Don't go by what happened with Claude Opus 4.6: when fast mode was removed there on June 29, 2026, requests kept succeeding at standard speed and standard rates. Claude Opus 4.7 was announced with a hard failure instead.